A manufacturing engineer deepens a pocket by changing a parameter, regenerates the cutting path, and finds the result looks just like the earlier one. His script also cannot reliably tell when generation has finished.

Both problems appear in the Claude for Manufacturing plugin's CAD adapter reference, which records behaviors seen on the live Fusion connector. First, a parameter edit does not invalidate an existing toolpath. The script must call `clearToolpath` before regenerating, or the old path is read as new. Second, the future that `generateToolpath` returns is unreliable, so scripts do not wait on its return. They poll `op.isGenerating` and `op.hasToolpath` instead, spreading the polling across calls. His corrected order is to change the parameter, call `clearToolpath`, start `generateToolpath`, poll those two properties, and only then read the path.